How do you stop offering a tool halfway through a Claude API session without losing earlier reasoning? Leave the `tools` array alone. Deleting an entry fails the preserved-thinking prefix check, which compares the conversation before each replayed `thinking` block with what the block recorded. Keep the definition where it is, and have the harness return a normal "not available" error for any further call to that tool. The withdrawal itself is communicated with a `tool_removal` block.